# Reference note: diagnosing Claude Code plugins from the shell

Two shell commands, `claude plugin list` and `claude plugin update`, cover several plugin problems without opening a Claude Code session.

## `claude plugin list`

The command prints the same list as **Installed** in the in-session `/plugin` panel, with each plugin's version, scope, and `Status: ✔ enabled`. It is a first check when an installed plugin does nothing.

It also shows package notes. `The packages it lists are not installed` or `were not installed, because ...` marks a plugin whose dependency install produced no `node_modules` directory. Such a plugin loads, though the parts relying on those packages may not work.

## `claude plugin update`

**Retrying an unfinished dependency install.** The `are not installed` wording means the install is able to run but didn't complete, perhaps from a failure or timeout. Run the command that the note supplies (updating from `/plugin` works too), and read the output for the cause if it fails again:

```shell
claude plugin update formatter@my-marketplace
```

With `CLAUDE_CODE_DISABLE_NONESSENTIAL_TRAFFIC` set, neither route retries, and each reports that the plugin is at its latest version.

**Refreshing a plugin stuck in the desktop app.** This applies to a plugin installed from a marketplace that isn't on your claude.ai account. Open a terminal in the session's folder, install Claude Code if the `claude` command is missing, get the name and scopes from `claude plugin list`, and update once for every scope:

```shell
claude plugin update formatter@my-marketplace --scope project
```

The new version loads when you start a new session in the desktop app.